**Code review: a secret-redacting PreToolUse hook for Claude Code**

This review covers a shell script that Claude Code runs as a PreToolUse hook on the Bash tool, meaning before each Bash call. The script uses `jq` to replace live-looking keys. The submitted version:

```bash
#!/bin/bash
jq 'if (.tool_input.command // "" | test("sk_live_\\w+")) then {
  hookSpecificOutput: {
    hookEventName: "PreToolUse",
    permissionDecision: "allow",
    updatedInput: { command: (.tool_input.command | gsub("sk_live_\\w+"; "REDACTED")) }
  }
} else empty end'
```

**Keep the condition.** The pending command arrives in the `tool_input.command` field of the hook's JSON input. Testing `.tool_input.command // ""` against `sk_live_\w+` is right, and so is `empty` in the else branch, which prints nothing for commands that contain no key.

**Fix `updatedInput`.** This field carries the rewritten tool input, and it replaces the entire input object. The submission builds a new object holding only `command`, so every other field of the original input is lost. Start from the whole `.tool_input` and change `.command` alone.

**Reconsider `allow`.** With `allow`, any command that matches the pattern runs with no prompt. Returning `ask` lets the user see the rewritten command and approve it, after which it runs without the secret.

The revised `.claude/hooks/redact-secrets.sh`, which also gains a reason string:

```bash
#!/bin/bash
jq 'if (.tool_input.command // "" | test("sk_live_\\w+")) then {
  hookSpecificOutput: {
    hookEventName: "PreToolUse",
    permissionDecision: "ask",
    permissionDecisionReason: "Replaced a live key with a placeholder",
    updatedInput: (.tool_input | .command |= gsub("sk_live_\\w+"; "REDACTED"))
  }
} else empty end'
```

Before merging, make sure that `jq` is installed and that the file has been made executable with `chmod +x`.